For its account research step, the Common Room plugin's call-prep skill follows the plugin's account-research skill with priorities suited to a call. It puts first recent product signals, open opportunities or the renewal timeline, risk signals (declining usage, support tickets, churned seats) and key recent events (funding, executive change, new hire). Within the activity history it favors Gong and call recording activities, since they show what was said in earlier conversations, and it does not filter out call recordings by activity origin.